**Someone told me the package option is really just pip and npm. We use Rust, Ruby and a bit of Go. Are we out of luck?**

Your languages are included. Setting `allow_package_managers` to `true` in a Claude Managed Agents cloud environment (beta) with `limited` networking adds, among other hosts:

- Rust: `crates.io`, `index.crates.io`, `static.crates.io`, `static.rust-lang.org`
- Ruby: `rubygems.org`, `index.rubygems.org`
- Go: `proxy.golang.org`, `sum.golang.org`
- Python: `pypi.org`, `files.pythonhosted.org`
- Node.js: `registry.npmjs.org`, `registry.yarnpkg.com`, `nodejs.org`
- PHP: `packagist.org`, `repo.packagist.org`

The two Go services accept only some `GET` and `HEAD` requests. Anthropic can change this list. If the agent reads untrusted input, a successful prompt injection could copy files out of the sandbox through an allowed host.